Reporting on a Zoom webinar can mean retrieving its details, its participants, its polls, its Q&A or its survey. Each of these five report types has its own API, and in Zoom's classic OAuth scope list all five appear under the same scope, `report:read:admin`. The mapping is recorded in the classic scopes reference that ships with the oauth skill of the Zoom plugin for Claude, in the anthropics/knowledge-work-plugins repository.